**Questions and answers: is email-agent 1.0.0 relevant to a mail search project?**

A developer browsing anthropics/claude-agent-sdk-demos may wonder whether the email-agent demo is worth studying for a task that involves finding messages in a mailbox. These answers describe version 1.0.0.

*What was version 1.0.0?*
It was the first release of the Email IMAP Search Script, and it carried the date 2025-08-01.

*What could it do?*
The release brought email searching over IMAP (the Internet Message Access Protocol, used to reach mail stored on a server), with support for various search criteria. Someone whose goal is locating messages through IMAP is looking at the same problem that this release addressed.

*Was there anything to learn from besides the code?*
Yes. Email search examples were part of the release, listed among its features together with documentation.

*What did the documentation cover?*
Three things shipped on 2025-08-01. A complete README gave setup and usage instructions. Environment configuration examples showed how the environment could be configured. API documentation described `EmailSearcher`, the class in the release's TypeScript implementation.

*Which piece matches which need?*
For getting the 1.0.0 script installed and running, the README was the relevant part. For configuring the environment, the configuration examples applied. For calling `EmailSearcher` from code, the API documentation was the reference, and the email search examples illustrated searches.